Anthropic's webinar "Measuring AI Fluency at Your Organization" starts from a specific situation: an organization has rolled out AI, and its leadership wants to know whether the rollout is working. In Anthropic's framing, seat counts and logins cannot show whether people are actually getting good at using AI. One listed topic of the webinar, scheduled for October 13, 2026, was why usage numbers alone do not capture AI Fluency.